`anthropic.BetaManagedAgentsUserToolConfirmationEventParamsResultDeny` serves as the starting value when Go code answers a paused Claude Managed Agents tool call. Its counterpart, `anthropic.BetaManagedAgentsUserToolConfirmationEventParamsResultAllow`, replaces it only if your own check passes. That check is a function you supply, `approve(e anthropic.BetaManagedAgentsStreamSessionEventsUnion) bool`, which asks a person or applies your rule and should deny when unattended.

```go
result := anthropic.BetaManagedAgentsUserToolConfirmationEventParamsResultDeny
if approve(current) {
    result = anthropic.BetaManagedAgentsUserToolConfirmationEventParamsResultAllow
}
```

The chosen constant goes in the `Result` field of the tool confirmation in the Anthropic Go SDK (beta namespace).